**`tool_parameters` on Cowork's `tool_decision` event**

`tool_parameters` is a JSON string of tool-specific parameters on the OpenTelemetry event that Cowork logs for a tool permission decision. For tools from an MCP server, it includes `mcp_server_name` and `mcp_tool_name`. Its presence depends on content capture, the setting that chooses what content events carry beyond metadata. When content capture doesn't include the `toolDetails` category, `tool_parameters` can be absent, and those two names with it. Cowork monitoring is available for Team and Enterprise plans.